An organization admin is the person to contact when the Claude Console won't let you make a Developer API key. Admins can give you a different role, change the settings that govern key creation, or issue a service account key that your workload can use. The signs that you need this help are a permission message from the Console or a **Create key** button that is absent or disabled.